**Thinking turned to `disabled` on a Claude fallback retry**

When a retry after a refusal carries `disabled` thinking that you never requested, the original request probably had `thinking: {"type": "between_tools"}`. That value gets swapped unless the fallback entry has its own `thinking` that applies, which on streams happens only in Python, Go and PHP. Nothing else is adjusted: an unsupported `speed` or effort level comes back as a 400 from the fallback model and should be fixed on the entry. Both behaviors come from the Claude SDKs' beta client-side refusal fallback middleware.